A product manager at a bike rental company wants a revision made to the company's booking app, and she doesn't like approving changes unseen. She wants a way to send the request and then look at what differs, which files exist and what was edited.

The app is a Lovable project, so the Lovable MCP Server in the Claude marketplace is the relevant connector. It includes two messaging tools and four inspection tools:

```
send_message
get_message

get_diff
list_files
read_file
list_edits
```

`send_message` and `get_message` form the messaging pair. On the inspection side, `get_diff` is named for a diff, meaning a view of differences, `list_files` and `read_file` deal with files, and `list_edits` deals with edits. Iterating on and inspecting Lovable projects are two of the four activities that the server supports, next to creating and deploying them.